**The fifteen resources under `beta` in the Managed Agents SDKs**

The `beta` namespace of the Anthropic SDK client (`client.beta.*` in Python and TypeScript, `client.Beta.*` in Go) holds every resource of Claude Managed Agents, which is in beta. Fifteen resources make up that surface: agents, agent versions, environments, environment work for self-hosted setups, sessions, session events, session threads, session resources, deployments, deployment runs, vaults, credentials, memory stores, memories and memory versions. Go method names for deployments and deployment runs are not yet documented and have to be looked up in the Go SDK repository.